Should an agent edit always be applied, or only if the agent is still at the version the caller expects? The Claude Managed Agents beta leaves that choice to each request. A script whose change must land regardless of other writers sends no version, and whichever write arrives last wins. A tool that would prefer a 409 on a mismatch sends a version number of 1 or more, which is optimistic concurrency. Both go through the same endpoint, UpdateAgent (`POST /v1/agents/{agent_id}`), and the difference is whether its optional `version` field is present.